# Worked Example: Choosing Electron and Python Versions for the Zoom Meeting SDK Sample

Suppose a developer is preparing an Electron desktop app based on the Zoom Meeting SDK sample and must settle two tool versions. The Zoom plugin for Claude, found in the `anthropics/knowledge-work-plugins` repository, covers both questions in its Electron Meeting SDK troubleshooting notes.

**Which Electron version?** Reading the SDK package README, the developer meets the two statements that the plugin flags. One mentions installing Electron `33.0.0`. The other says the sample app currently does not support Electron 10 or above. Following the first instruction would install a version that the second statement excludes. The plugin's notes do not pick one statement as correct. They advise regarding the sample README's version text as inconsistent and validating against official current compatibility guidance before rollout. The developer therefore sets the README's numbers aside and checks that guidance before shipping.

**Which Python version?** The sample package notes, as the plugin reports them, mention distutils-related build issues with newer Python and suggest older Python versions. The plugin's notes name no particular Python version. Their advice has two parts: pin the build environment versions in CI, the continuous integration system that runs automated builds, and document the exact toolchain used for the release branch.

**Outcome.** The developer ends up with an Electron version validated against official current guidance, a CI configuration in which the build environment versions are pinned, and a written record of the toolchain that the release branch used.